Arguments from Claude Sonnet 5.5 do not always match a lookup table exactly. A city may arrive as "Paris, FR" when the data is keyed by "Paris", and a topic may arrive as "London tech" or "technology news" when the category is "technology". Tool code behind the Claude API should absorb such variation. The Claude Cookbook's extended thinking example does so in Python: `location.split(",")[0].strip()` normalizes the input of its mock `weather` tool, and `topic.lower()` followed by a loose substring match serves its mock `news` tool.